**Last I assumed, counting tokens for Claude was a beta thing limited to a few models on Anthropic's own API. Still true?**

No. Token counting, which measures a message's tokens before sending, is a stable feature, and all active models support it on the Claude API. It is also stable on these platforms:

- Amazon Bedrock
- Amazon Bedrock (bedrock-runtime), where it works through Amazon Bedrock's `CountTokens` API
- Claude Platform on AWS
- Claude Models on Google Cloud, both Anthropic managed and Google managed
- Microsoft Foundry

The statement that every active model supports it applies to the Claude API specifically; for a cloud platform, check token counting availability there for your model.